**`org_library_submission_withdrawn`**

`org_library_submission_withdrawn` is an activity type in the Compliance API feed, `GET /v1/compliance/activities`. It records that a pending submission to the organization library was withdrawn before any reviewer decided on it. The record includes `library_submission_id` and `reason`, which says why it was withdrawn and is "requester", "source_removed" or "unspecified". It also has `source_kind` ("plugin", "skill" or "unspecified") and `source_plugin_id`, the member's own skill or plugin that had been submitted.